`ACTIONS_SPEC.md` is the file that the action-creator skill in Anthropic's email-agent demo names as the full specification of actions, the one-click email operations that users trigger from buttons in the chat. The skill locates it in the project root. According to the skill, it covers complete type definitions, the ActionsManager implementation, the WebSocket protocol, frontend integration, advanced examples, and logging and the audit trail. The demo lives in the anthropics/claude-agent-sdk-demos repository and is intended for local development only.